`default` is the name of the environment that the Helm charts create when self-hosted Claude Managed Agents is installed on Kubernetes. Start sessions in it wherever the quickstart uses `compose-sandbox`. Each session gets its own sandbox pod, where the agent's shell and file tools run, and this command lists it next to the dispatcher's pod:

```bash
kubectl -n cma get pods
```

By default, the sandbox pod goes away about 5 minutes after the agent's turn ends.